The clinical-trial-protocol skill in Anthropic's anthropics/healthcare repository includes three sensitivity analyses in its sample size section. One lowers the effect size by 20% (× 0.8), one raises the effect size by 20% (× 1.2), and one raises the standard deviation by 20% (× 1.2). Each scenario gets a recalculated N per arm. The conclusion warns that the study may be underpowered or overpowered if the actual effect size or variance differs substantially from the assumptions.